With the ARN of an AWS KMS key copied, a Claude Platform administrator can register it as a customer-managed encryption key (CMEK) in the Claude Console. The ARN goes into the **KMS key ARN** field and is submitted with **Add**. That field comes after a first step in which the administrator types a **Display name**, chooses **AWS KMS** and clicks **Continue**. The whole flow begins with the **Add key** button under **Encryption keys**.